A volunteer-scheduling assistant for food banks calls the Claude API from its backend using only its service account. One food bank shows as **Linked**, but requests charged to it return 403 `user_profile_not_billable`. The developer then recalls turning off operator-only authentication for the app.

In linked billing, a Claude Platform OAuth beta feature that charges usage to a customer's organization, that change leaves one credential able to bill a customer: the customer's own access token. The service account alone is refused regardless of the **Linked** label.

What to do next depends on the tokens stored for the food bank:

- With a valid access token, send the request using it.
- With an expired access token, refresh the OAuth tokens first, then send.
- With no refresh token, or a refresh that returns `invalid_grant`, link the customer again.